**When plan-payroll gets to the actual payroll prep, it reruns the cash forecast to check the run clears, doesn't it?**

It doesn't. In Step 3 of the plan-payroll skill from Anthropic's Small Business plugin, Claude invokes payroll-prep with the pay period, the roster and the cash verdict from Step 1, carrying that verdict forward instead of recomputing it. To report whether the run clears, payroll-prep uses the forecast the chain already produced plus whatever the Step 2 invoice reminders are expected to collect. Its output is a run sheet listed person by person, every anomaly flagged against the person it belongs to, totals, and the cash needed on the pay date.